**Which Claude Tag API calls are unsafe to simply resend after a server error?**

Two groups are excluded from a plain resend: requests that create a Claude Tag Bundle, and requests for a Bundle's repositories or plugins. For a repositories or plugins request, read the list again first to see what was stored, and retry only if you still need the change.

Every other request to this beta API follows one rule for both statuses. A `500` is an internal error, a `503` is usually temporary, and in either case you resend the request unchanged with exponential backoff, meaning longer waits after each failure. Put a ceiling on the number of attempts, and stop to investigate the cause if they all fail.